**Ranking keys by call count**

Which integration calls Claude most often? Mei, a platform lead, wants that list, but her report keeps putting the biggest token consumers on top, so she re-sorts it by hand. On the Claude API's beta endpoint `GET /v1/organizations/analytics/usage`, the `order_by` query parameter picks the row order. It defaults to `total_tokens` and also accepts `output_tokens`, `requests`, `time` and `uncached_input_tokens`. The `order` parameter sets the direction, `asc` or `desc`, with `desc` as the default.

```
GET /v1/organizations/analytics/usage?starting_at=2026-04-01T00:00:00Z&group_by[]=api_key_id&order_by=requests
```

Adding `order=asc` puts the keys with the fewest requests first. The value `time` takes effect only when `time_bucket_width` is set. Mei authenticates with an Admin API key or an API key with the `read:analytics` scope. The endpoint answers organizations with HIPAA readiness enabled with a 400 error.